Before the end-to-end tests of the Claude Agent SDK for Python can be run against the real Claude API, the project's development dependencies have to be in place, alongside a valid Anthropic API key. In the anthropics/claude-agent-sdk-python repository, a single pip command installs them, using the `-e` flag and the quoted target `".[dev]"`:

```bash
pip install -e ".[dev]"
```